A working connector to a private Model Context Protocol (MCP) server is the last piece of a Claude Enterprise MCP tunnel setup: a member with the Owner or Primary Owner role adds it in claude.ai under **Organization settings > Connectors**. Before that, the infrastructure team has started a few containers built from Anthropic's published images, called the tunnel stack, in its own network. Those containers need tokens, which the Owner created together with the tunnel under **Organization settings > Tunnels**.